A community sports league wants an assistant that reads fixtures from a website, enters them in a spreadsheet and files the result in the right folder. The volunteer developer has started writing one custom integration per step and is tiring of it.

Claude's computer use tool (`computer_toolset_20260801`) works through a desktop with screenshots, mouse and keyboard, so ordinary programs can do each step. Its sandboxed computing environment includes preinstalled Linux applications that Claude can use to complete tasks, such as Firefox, LibreOffice, text editors and file managers. For the league, Firefox covers the website, LibreOffice covers the spreadsheet, and a file manager handles the folders.

The developer adds `{"type": "computer_toolset_20260801"}` to the `tools` array of a Messages API request, with no beta header, and the application runs each call in that environment. If the job stayed entirely inside webpages, the browser use tool would be the closer fit.